For a home-renovation estimator, a developer wants the activity feed to group everything belonging to one large multi-stage job. She has been guessing job boundaries from the wording of the agent's messages.

Claude Managed Agents (in beta, header `managed-agents-2026-04-01`) reports these boundaries itself. When the session's agent has dynamic workflows turned on, seven `workflow_run.*` event types arrive on the session's stream:

- `workflow_run.created`
- `workflow_run.status_running`
- `workflow_run.status_idle`
- `workflow_run.status_ended`
- `workflow_run.error`
- `workflow_run.phase_started`
- `workflow_run.phase_ended`

Each includes `workflow_run_id`, which she can use as the grouping key. The field is `workflowRunId` in Java, `workflowRunID` in PHP, and `WorkflowRunID` in C# and Go. On `workflow_run.error` it is `null` when no run was created, so the feed needs a place for errors that belong to no job.